**A short document meant to be decided on**

Some product risks call for a write-up that a person reads and then acts on by making a choice. In Anthropic's claude-for-legal repository, that write-up is specified as a self-contained document running 2-4 pages. A slide deck is the wrong form for it, and so is a memo written for the file. The instructions that set this length and purpose belong to feature-risk-assessment, a skill in the product-legal plugin, which calls its output a decision document.